**New to retrieval on the Claude API here. Do I fetch passages before calling Claude, or let Claude ask for them?**

Both designs work with search result content blocks (`"type": "search_result"`), the format that lets Claude cite your own documents. The first route is through tool calls: you define a custom tool, it fetches content at runtime when Claude calls it, and it returns `search_result` blocks. That is how you build a dynamic RAG (Retrieval-Augmented Generation) application. The second route is top-level content: you put the blocks straight into the user message. Choose that one when the content is already pre-fetched or cached. With citations enabled, Claude cites the results in either arrangement.